A quarterly competitive review compares like with like when all designers and PMs score competitors by one method. Claude Cowork supports this through a shared skill. After a user saves a competitor audit as a custom skill, it holds the team's rubric, severity scale and framing of which patterns to steal or avoid. Sharing that skill, named `/heuristic-audit` in Claude Academy's example, gives teammates the same standards.